A `bwrap` error from Code session shell commands in Claude Desktop on Claude for Government can come from a container-based Linux workspace where the sandbox cannot start. To run sessions there, an administrator sets **Shell command sandbox** to **Off** (Config page, **Claude Code** section, **Advanced settings**) for the affected members, for example a directory group. The change follows them to all devices and to the Claude Code command-line tool, wherever the organization's Claude Code settings reach. Commands then run under the user's permission mode, and **Allowed network hosts** and **Allowed workspace folders** stop confining them.